# Code Review: Claude Token Counting on Google Cloud (Google Managed)

The submitted change calls the Claude Token Count API, which counts input tokens without creating a Message, through the Google managed route:

```bash
curl https://aiplatform.googleapis.com/v1/projects/$ANTHROPIC_VERTEX_PROJECT_ID/locations/global/publishers/anthropic/models/claude-opus-5-5:rawPredict \
    -H 'Content-Type: application/json' \
    -H 'anthropic-version: 2026-10-21' \
    -H "Authorization: Bearer $(gcloud auth application-default print-access-token)" \
    -d '{"model": "anthropic.claude-opus-5-5",
         "messages": [{"content": "Hello, world", "role": "user"}]}'
```

**Comment 1, URL.** The token-counting address ends in `count-tokens:rawPredict`. Please take the model name out of the path, because the body's `model` field is what selects the model to count for.

**Comment 2, version.** The hyphenated header matches the Microsoft Foundry and Google Cloud (Anthropic managed) examples. The Google managed example drops that header and carries `"anthropic_version": "2026-10-21"` in the JSON.

**Comment 3, model ID.** The `anthropic.` prefix comes from the Amazon Bedrock example. Google managed uses `claude-opus-5-5`, as do Foundry and the Anthropic managed Google route.

**Comment 4, no change needed.** The `Content-Type` header, the gcloud application-default bearer token and `locations/global` are all correct.

The revision that addresses these comments:

```bash
curl https://aiplatform.googleapis.com/v1/projects/$ANTHROPIC_VERTEX_PROJECT_ID/locations/global/publishers/anthropic/models/count-tokens:rawPredict \
    -H 'Content-Type: application/json' \
    -H "Authorization: Bearer $(gcloud auth application-default print-access-token)" \
    -d '{"anthropic_version": "2026-10-21",
         "model": "claude-opus-5-5",
         "messages": [{"content": "Hello, world", "role": "user"}]}'
```

The revised request has two headers and three body fields. A system prompt or tool definitions can be included through the `system` and `tools` fields when they should be part of the count.